**Q: I don't want skills that people enable on claude.ai landing in their Claude Code terminal sessions. Do I have to switch off Plugins and skills for the whole organization?**

You don't have to. Turning off the **Plugins and skills** setting for your organization on claude.ai is the broad option: Claude Code stops syncing both skills and plugins, and on v2.1.273 or later it also removes the ones it already synced.

To leave that setting on and stop terminal sessions from downloading just one kind, set its key to `false` in Claude Code managed settings. For skills:

```json
{ "syncClaudeAiSkills": false }
```

The matching key for the plugins that developers enable on claude.ai is `syncClaudeAiPlugins`.